**Shopping Inside Claude: The Shop Plugin**

Shop is a plugin listed on the Claude marketplace at claude.com/marketplace/plugins/shop, where it carries the tagline "All your favorite brands." Its purpose is product search within Claude. A user enters what they are looking for and receives recommended products in return.

The Shop listing gives two sample searches. One is open-ended, "Gift ideas?", and the other names a kind of item, "Snowproof boots?". According to the listing, the recommended products range "from local stores to the world's biggest brands," so both small and very large sellers fall within the plugin's stated reach.

Among the tools that the plugin provides, which are the named operations it makes available to Claude, three have names that refer to the catalog or to products:

- `search_catalog`
- `lookup_catalog`
- `get_product`

Two more tools are named for orders and the account rather than for merchandise. These are `search_orders` and `get_account`. The marketplace listing gives each tool by name only, without describing its parameters or results.

Searching is the first half of the experience that the listing describes, and buying is the second. When a shopper is ready to buy, they can check out instantly with Shop.app. The listing adds a claim about where the purchase goes, in these words: "Each purchase directly supports brands you love." That statement is the Shop listing's own description of the benefit to brands.